**Checking before I wire this up: in Zoom's Linux `JoinParam4WithoutLogin`, `app_privilege_token` is the token tied to raw data, correct?**

Correct. The Zoom Meeting SDK Linux reference in the partner-built Zoom plugin (anthropics/knowledge-work-plugins) annotates that field as the app privilege token for raw data. The struct's token fields include these three, each declared as `const zchar_t*`:

```cpp
const zchar_t* userZAK;             // Zoom Access Key
const zchar_t* app_privilege_token; // App privilege token (for raw data)
const zchar_t* onBehalfToken;       // On behalf token
```

`userZAK` holds the Zoom Access Key (ZAK), and `onBehalfToken` holds the on behalf token. The same reference lists a recording token, passed as `app_privilege_token`, as one of four ways to qualify for raw data access, the others being host status, co-host status and recording permission from the host.